An administrator preparing a Claude Desktop profile for a managed fleet gets values checked at entry time and works through related configuration keys one group at a time. The groups appear as sections down a left sidebar, and the intended path is to take them in order. This guided, validating editor is the app's configuration window, which Claude Desktop opens from **Developer → Configure Third-Party Inference…** once Developer Mode is enabled.